Six consultants share one research chatbot, and Benedikt, who maintains it, wants each of them to see only their own conversations in the sidebar. The app is the Chat SDK × Claude Managed Agents quickstart, where every conversation is a Managed Agents session and the sidebar lists sessions by agent.

The first step is replacing the demo `getUser` with a real session lookup, so that each request resolves to a user ID. Benedikt then scopes sessions per user in two places. When a session is created, he writes the resolved user ID into the session's `metadata`. He then filters on that value in `listSessions` and in `ownedSession`, the gate that every session-touching route passes through.

With both filters in place, one user cannot list or replay another user's conversations.